**Running self-hosted Claude Managed Agents on fewer than two CPUs**

Two CPUs is the stated minimum for a host that runs self-hosted Claude Managed Agents with Docker Compose, and the architecture can be either x86-64 or Arm. A host below that minimum needs one extra step. While creating `.env`, the file beside `docker-compose.yml` that Compose reads, give the number of CPUs the host has as the value of `CMA_SANDBOX_CPUS`.